# Migration notes: moving a planned MCP tunnel install from Helm to Kustomize

A team on Claude Enterprise drafted its MCP tunnel install around Helm, then standardized on Kustomize. Both are supported on Kubernetes, alongside Argo CD and `kubectl apply`; Docker Compose serves Linux hosts.

**What changes: the certificate option.** The stack's proxy, `mcp-proxy`, needs a server certificate from a certificate authority (CA) that the tunnel trusts. The draft used a setup token. Kustomize, like `kubectl apply`, needs **Your own server certificate**. That rules out the setup token and also **Your own CA**, the option for deployments that can't have a setup token or reach `api.anthropic.com`. The new choice would still work if several clusters came to share one CA, a case that accepts either your own server certificate or your own CA.

**What stays: the tools.** The prerequisites remain `kubectl`, Helm 3.19 or later, cosign 3 or later, and OpenSSL 3, with bash or zsh as the shell.

**What stays: release verification.** Replace the placeholders with digests from the MCP tunnel releases page and run the same subshell:

```bash
(
  set -- \
    --certificate-identity-regexp '^https://github\.com/anthropics/(mcp-gateway|tunnel)/\.github/workflows/publish\.yml@refs/heads/main$' \
    --certificate-oidc-issuer https://token.actions.githubusercontent.com
  for REF in \
    us-docker.pkg.dev/anthropic-public-registry/charts/tunnel@<chart-digest> \
    us-docker.pkg.dev/anthropic-public-registry/images/tunnel-gateway@<gateway-digest> \
    us-docker.pkg.dev/anthropic-public-registry/images/tunnel-client@<client-digest>
  do
    cosign verify "$@" "$REF" > /dev/null &&
      cosign verify-attestation --type slsaprovenance1 "$@" "$REF" > /dev/null &&
      echo "Verified $REF" || exit 1
  done
)
```

`set --` loads the two identity flags once, and both cosign commands reuse them through `"$@"`. A reference is echoed as verified only when the signature and the `slsaprovenance1` attestation both pass; otherwise `exit 1` ends the subshell. Deploy only after three `Verified` lines.